`safeguards_storage` and `transcripts_storage` are members of the `inference_data_privacy` block of `anthropic_beta_workspace` in the Anthropic Terraform provider (public beta). They take the same form, and either can be set alone. This attaches External Storage:

```terraform
safeguards_storage = { external = { external_storage_id = "estrg_..." } }
```

Setting a member to `{ internal = {} }` detaches it. With zero data retention, `safeguards_storage` is set to `{ none = {} }` instead. An attach or a detach takes effect some time after the apply.